**Q: Two `code-review` skills, both project-level. One in `<project>/.agents/skills/`, one in `<project>/.<your-client>/skills/`. Am I required to prefer my client's own folder?**

You aren't. For a collision inside a single scope, an Agent Skills client may keep either the first skill it finds or the last one. Both are acceptable. What matters is that you pick one rule and apply it consistently, so that the same `code-review` skill is chosen each time.

Whichever rule you choose, log a warning when the collision happens. That message tells the user that one of their skills was shadowed by another with the same `name`. Collisions across scopes are a different case with a fixed convention: a project-level skill overrides a user-level one.